**Oversized or unreadable Markdown in a Plugin**

A Plugin version may include a skill, command or other Markdown file whose frontmatter or text exceeds a size limit or cannot be read. When that file could affect the classification, the Plugins API withholds the `contained` label and returns `null` or `privileged`, or `remote` where another declaration justifies it. That outcome shows in the Plugin object's `reach` field. Claude Enterprise organizations can use the Plugins API, while Claude Console organizations and organizations with HIPAA readiness enabled cannot.